A catering company photographs handwritten delivery slips, several per event, and runs them through a Claude model older than Claude Opus 4.5 to total the quantities. Staff then retype the totals into a supplier's web portal. The developer wants better extraction and less retyping.

Claude Opus 4.5 and Claude Opus 4.6 fit both goals. Compared to previous Claude models, they have improved vision capabilities and perform better on image processing and data extraction tasks. The gain is particularly clear when multiple images are present in context, which describes a stack of slips from one event. The improvements also carry over to computer use, where the models more reliably interpret screenshots and UI elements. The developer can move the extraction step to either model, include an event's slips together, and consider computer use with the same model for the portal entry.